**Q: I'm running a migration with strict invariants, and "Success criteria" feels too soft for it. Can the project-artifact page express harder requirements?**

It can, as an optional step. For a heavyweight project such as a migration with strict invariants, the project-artifact skill allows renaming "Success criteria" to "Requirements", separating must-haves from nice-to-haves, and attaching a falsifiable check to each. A check can be static, like "this diff is empty", or dynamic, like "run X with the flag on, observe Y stays flat". None of this is required, and the skill says to skip what you don't need.